The email address feedback@anthropic.com is where users can write to Anthropic with thoughts or suggestions about Claude, its AI assistant. It is one of two feedback routes that Anthropic names for users who encounter incorrect or misleading responses from Claude. The other is the thumbs down button, which tells Anthropic that a particular response was unhelpful.